**`paused` status on an `anthropic_beta_deployment`**

`paused` is the value that the read-only `status` attribute shows after the API pauses an `anthropic_beta_deployment`, and `paused_reason` holds the explanation. The API does this when a run fails in a way that retrying won't fix, such as when the deployment's environment or vault was archived or deleted. The Anthropic Terraform provider doesn't resume the deployment. Correct the underlying problem first, and unpause the deployment afterward.